Custom Agent Skills in Claude Code are directories containing a `SKILL.md` file, which Claude discovers and uses automatically. Their scope depends on their location. A personal Skill is stored in `~/.claude/skills/`, and a project-based Skill is stored in `.claude/skills/`. Beyond those two locations, Skills can also be shared through Claude Code plugins. No API upload is required.